**MCPB: intended distribution**

MCPB (MCP Bundle, `.mcpb`) is the format for packaging a local MCP server for Claude Desktop, and it suits internal use or private distribution. It is not the route to a directory listing: desktop extension listings in the directory are deprecated, and the directory no longer accepts MCPB submissions. A developer who wants a listing should either build a remote MCP server, which reaches people on every surface, or include the local server in a plugin.